Nadia, a solo startup founder, gave Claude Code a background task to fix her signup form. A minute later she typed "also update the error text" into the same box and pressed `Enter`. A second row appeared, and the first session never got her note.

That is how the main input of agent view, Claude Code's research-preview screen opened with `claude agents`, behaves. Every prompt entered there starts its own new session, so a second prompt runs alongside the first rather than following up on it. It is the way to run several sessions in parallel.

To answer an existing session, Nadia selects its row, presses `Space` to open the peek panel, types her reply and presses `Enter`. She should also remember that each session uses her subscription quota independently, which matters before dispatching many at once.